A ferry-booking company has services in four languages, and an engineer has been pasting the same client setup from one to the next to reach Claude on Amazon Bedrock's `bedrock-runtime` endpoint. The part that names the AWS region does not carry over, because each Anthropic SDK spells it in its own way.

```python
client = AnthropicBedrock(aws_region="us-west-2")
```

```typescript
const client = new AnthropicBedrock({
  awsRegion: "us-west-2"
});
```

```ruby
client = Anthropic::BedrockClient.new(aws_region: "us-west-2")
```

```rust
let client = bedrock::ClientBuilder::from_env()
    .region("us-west-2")
    // Required for models numbered 4.6 or lower
    .default_header("anthropic-version", "bedrock-2023-05-31")
    .build()?;
```

Python and Ruby share the snake_case name `aws_region`. TypeScript switches to camelCase with `awsRegion`. Rust drops the "aws" part and uses a `.region(...)` method on `bedrock::ClientBuilder`. With a regional model ID prefix such as `us.`, the value must be a region that the prefix covers.